The Zoom Meeting SDK for React Native has separate patterns for joining and for starting a meeting, according to the Zoom plugin's `zoom-meeting-sdk-react-native` skill in anthropics/knowledge-work-plugins. The Join Meeting Pattern uses a JWT (JSON Web Token), a `meetingNumber` and a password. The Start Meeting Pattern is for the host and is ZAK-based: the app passes `zoomAccessToken`, which is the ZAK. Examples are in `examples/join-meeting-pattern.md` and `examples/start-meeting-pattern.md`.